**My request builder always makes the persona the opening element of the messages array, with role `system`. Will the Claude API take that?**

No. The Claude API does not allow a `{"role": "system", ...}` entry as `messages[0]`. A system prompt, meaning an instruction that applies from the beginning of the conversation, belongs in the separate top-level parameter named `system`. Change your builder so that it lifts the persona out of the list and passes it there. With the Anthropic Python SDK the request looks like this:

```python
response = client.messages.create(
    model="claude-opus-5-6",
    max_tokens=16000,
    system="You are a helpful coding assistant. Always provide examples in Python.",
    messages=[{"role": "user", "content": "How do I read a JSON file?"}],
)
```